**Q: So if my Android Contact Center project also needs API automation, the Zoom plugin points to a different skill for that, yes?**

Yes. The `contact-center/android` skill in the partner-built Zoom plugin (anthropics/knowledge-work-plugins) covers the Zoom Contact Center SDK for Android, and it lists two "Common Chains" that lead to other skills in the same plugin.

Contact Center API automation goes to the `rest-api` skill, linked as ../../rest-api/SKILL.md. Contact Center app and engagement context goes to the `zoom-apps-sdk` skill, linked as ../../zoom-apps-sdk/SKILL.md. A project that pairs a native Android integration with API automation would use the first chain, and one that needs app and engagement context would use the second.